A startup founder learns best from working code. She wants to see a basic Zoom chat bot first and then one that talks to Claude, so that she can judge how much work an AI assistant would be.

The `build-zoom-team-chat-app` skill, part of the Zoom plugin, links to sample code in Zoom's GitHub organization, and two of the repositories match her plan. The Chatbot Quickstart, `zoom/chatbot-nodejs-quickstart`, is the official tutorial. The Claude Chatbot, `zoom/zoom-chatbot-claude-sample`, shows AI integration.

```
https://github.com/zoom/chatbot-nodejs-quickstart
https://github.com/zoom/zoom-chatbot-claude-sample
```

She can work through the quickstart to see a plain chatbot and then read the Claude sample for the AI part. The skill describes the general LLM integration pattern as four stages: user input arrives, the chatbot receives it, it calls the LLM, and it sends the response.